The `thinking` parameter on Claude Opus 5 defaults to adaptive thinking in the Claude API: leaving it out is equivalent to sending `{type: "adaptive"}`. Raw thinking tokens are never returned by this model. The setting `thinking: {type: "disabled"}` turns thinking off, but Claude Opus 5 accepts it only when effort is `high` or lower. Combined with effort `xhigh` or `max`, the disabled setting produces a 400 error.